**Design note: monitoring an expense agent built on the Claude Agent SDK**

*Goal.* We want to trace each expense submission end to end and confirm that prompt caching, the reuse of a repeated request prefix at lower cost, is working.

*Tracing.* We will use OpenTelemetry (OTel). The Claude Agent SDK runs on the Claude Code runtime, and that runtime exports OTel metrics and events when enabled. Our collector feeds Grafana, and the same export could point at Datadog, Honeycomb or Langfuse. Each tool call and API request emits an event carrying a `prompt.id`, so our dashboards will group by that value to tie activity to its originating prompt.

*Configuration.* The deployment environment sets five variables:

```bash
export CLAUDE_CODE_ENABLE_TELEMETRY=1
export OTEL_METRICS_EXPORTER=otlp
export OTEL_LOGS_EXPORTER=otlp
export OTEL_EXPORTER_OTLP_PROTOCOL=grpc
export OTEL_EXPORTER_OTLP_ENDPOINT=http://your-collector:4317
```

*Risk.* Telemetry is optional and the agent runs identically with it on or off, so developers can leave the variables unset locally.

*Caching.* No work is planned here. The SDK caches the system prompt and tool schemas by itself after the first call, and later calls that share the prefix are charged a reduced input token cost for it.

*What counts as healthy.* We will read `cache_creation_input_tokens` and `cache_read_input_tokens` from `ResultMessage.usage`, the token counts on the last event of each run. On a cold cache, the first run should be mostly creation and the second mostly reads. We will not alert on nonzero creation in repeat runs, because one query triggers multiple API requests in the tool-calling loop and each one extends the cached prefix. The expected trend is creation shrinking as reads grow.